**Requirements for adding a Plugin to a Claude Tag Bundle**

Two conditions apply to each new entry in the `plugin_ids` list sent to the Claude API's beta Update Bundle Plugins method. Its identifier begins with `plugin_`, for example `plugin_01JyHfbRkZvD1gW7oTqXc3Ne`, and the organization has that Plugin available. These conditions concern added Plugins, since one already in the Bundle may stay. If an added Plugin is unavailable to the organization, the response has status 400 and `error.details.error_code` is `plugin_not_available`.